Image results, which Claude displays in a chat when web search is enabled on a supported model such as Opus 5.5 or Sonnet 5.5, suit requests where seeing something helps. A user might ask Claude to:

- show what a recipe looks like before cooking starts
- find photos of a product under consideration
- help identify a plant, insect or object by searching for visual matches
- compare how similar items look side by side

The images appear next to Claude's text, each with a source link.